**Q: I ran `/heapdump` in Claude Code a while back. The automatic cleanup takes care of those files eventually, doesn't it?**

It doesn't. The `.heapsnapshot` files that `/heapdump` writes are touched by neither of Claude Code's cleanup mechanisms: the retention sweep, which removes data by age, skips them, and so does the `claude purge` command, which deletes a project's stored state. You have to delete them manually.

Their contents are the reason to do it. A heap snapshot can contain the full conversation and any credentials the Claude Code process held. When you clear local data on a machine, check whether anyone ran `/heapdump` there, and delete the `.heapsnapshot` files it wrote.